**Q: I was browsing the Claude Security plugin's files and found `early-reachability-audit.md`. What is it for?**

That file defines the Early Reachability Audit, stage 2 of the attack-surface-analysis skill's pipeline in the Claude Security plugin for Claude Code, kept in the anthropics/claude-plugins-official repository. The rules in the skill's SKILL.md also bind in this stage.

It tells Claude to map the sensitive and complex code paths that can be reached early in one of three ways: pre-authentication, 0-click (with no action by the victim), or before the protocol state transition that should gate them. The mapping applies regardless of the configuration a path requires, so code that runs only under a non-default option is still in scope.